A clinical researcher keeps a mental list of jobs that AI cannot do, based on a disappointing attempt some time ago, and she still does those jobs by hand. The "Find the limit" lesson in AI Fluency for Scientists, a Claude Academy course in beta, says that such a list goes out of date. Its key takeaway is that what AI can do keeps changing and keeps getting better, and that AI can often do a task today that it failed at last time. The practical step is to try the failed task again on the newest model. Following the lesson's method, she gives that model the hard task in one short prompt and sees how far it gets.